Adding back hosts is a late step in a certificate option change on a Claude Enterprise MCP tunnel. It covers hosts removed for either of two reasons: staying within three tunnel clients (pods and hosts), or removing the first install early. The condition is that the second install has passed its tool call test. Each returning host uses the second install as its first host.